The step from `xhigh` to `max` was the biggest in Anthropic's effort sweep, three runs of one prompt per level on Claude Opus 5.5. Effort is the Claude API control for tokens spent on a response.

| Level | Output tokens | Thinking tokens |
| --- | --- | --- |
| `xhigh` | 655–722 | 234–275 |
| `max` | 3,352–6,835 | 2,958–6,427 |

Output grew about 5–10 times. Use `max` only where you measure a gain, and expect the counts to change with prompt and model.